Kwame's script is supposed to refuse a retired slash command in Claude Code and, for other commands, pass Claude a note. He wrote all the output keys side by side in one flat JSON object and wonders whether that layout is correct.

It isn't quite. His script runs on `UserPromptExpansion`, the hook event that fires when a typed command expands into a prompt, and its JSON output has two levels. `decision` and `reason` sit at the top level, while `additionalContext` goes inside `hookSpecificOutput` next to `hookEventName`:

```json
{
  "decision": "block",
  "reason": "This slash command is not available",
  "hookSpecificOutput": {
    "hookEventName": "UserPromptExpansion",
    "additionalContext": "Additional context for this expansion"
  }
}
```

For the retired command he prints `decision` and `reason`, and the user sees the reason. For the others he omits `decision`, so the command proceeds and Claude receives the note alongside the expanded prompt.